Approving an entry before it posts matters when Claude can write to a ledger as well as read it. One Claude marketplace listing says that any entry Claude creates can be routed to the user for approval ahead of posting, and that a full audit trail comes with it. The listing belongs to the Rillet plugin, whose read and write access lets Claude act directly in the user's books, with Rillet handling the routing.